# Code review: a Python poller for List Review Notices

The function under review polls `GET /v1/compliance/review/notices`, the endpoint of the Claude API's beta Compliance API that lists Anthropic's notices to organizations. It uses Python's `requests` library. `HEADERS` holds the `anthropic-version` and `Authorization` headers, and `store` is the team's own persistence object.

```python
URL = "https://api.anthropic.com/v1/compliance/review/notices"

def poll(store):
    body = requests.get(URL, headers=HEADERS,
                        params={"created_at[gt]": store.marker}).json()
    for notice in body["data"]:
        store.insert(notice)
        store.marker = notice["created_at"]
```

**Wrong filter.** The endpoint has four optional date-time filters: `created_at[gt]` (after), `created_at[gte]` (at or after), `created_at[lt]` (before) and `created_at[lte]` (at or before). Polling calls for `created_at[gte]`, which also returns slightly older notices so that none is missed.

**No matching by ID.** That overlap brings back notices already seen, so results must be matched by `id` rather than inserted blindly.

**One page only.** The response's `next_page` cursor is ignored. It goes back as `page` until it is null, with the same filters and sort order, since a cursor works only with those of the request that returned it.

**Marker handling.** The stored value must be the largest `created_at` read, and it is saved after the last page.

The revision below adds `from datetime import datetime, timezone`-free comparison by leaving the choice of the largest timestamp to `store.save_largest`:

```python
def poll(store):
    params = {"created_at[gte]": store.marker}
    notices = {}
    while True:
        body = requests.get(URL, headers=HEADERS, params=params).json()
        for notice in body["data"]:
            notices[notice["id"]] = notice
        if body["next_page"] is None:
            break
        params["page"] = body["next_page"]
    store.upsert_by_id(notices)
    store.save_largest(n["created_at"] for n in notices.values())
```